Wanting to remove a weekly limit from the records office, Walt typed a zero into the field, reasoning that zero meant "off." Minutes later the office reported that its requests were being refused.

In Claude for Government, an empty spend cap and a $0 spend cap do opposite things. A spend cap limits what one organization can spend from its billing account in a 5-hour or 7-day window. Leaving a cap blank means no limit on that window. A cap of $0 refuses the organization's requests billed to the account until a tenant administrator raises or clears it. To fix the mistake, Walt opens the account's **Spend caps** section on the Billing page, expands the organization's row, empties the **7-day cap** field and clicks **Save caps**. Clearing the cap admits the organization's next request.